**A consumed tool runner cannot be reused**

A runner object returned by `client.beta.messages.tool_runner(..., stream=True)` in the Claude API's Python SDK (beta) can be iterated only once, and it exposes no `params` read from which the conversation could be fetched. After a `ValueError` caused by unparseable tool input, recovery therefore means building a fresh runner. Its `messages` come from a history list that the application mirrored during iteration.

```python
runner = client.beta.messages.tool_runner(
    model="claude-opus-5-6",
    max_tokens=64000,
    tools=tools,
    messages=history,  # mirrored while iterating the old runner
    stream=True,
)
```